The HighQ plugin for Claude retrieves data from three kinds of places in HighQ: files, folders and iSheets. Its Claude marketplace listing gives four examples of what that data might be, namely a matter tracker, a due diligence review, client documentation or a contract register. The plugin brings this legal matter context into Claude workflows.